**`with state:` around `client.beta.messages.create`**

`with state:` is how a non-streaming request in the Anthropic Python SDK uses a `BetaFallbackState`, the object that tracks which model accepted the conversation. On a client that has `BetaRefusalFallbackMiddleware` installed, call `client.beta.messages.create` inside that block with `model="claude-fable-5"`. If Claude Fable 5 refuses the turn, the middleware retries it on Opus 4.8 transparently. Read `message.model` afterward to learn which model served the response.

```python
from anthropic import Anthropic, BetaFallbackState, BetaRefusalFallbackMiddleware

client = Anthropic(middleware=[BetaRefusalFallbackMiddleware([{"model": "claude-opus-4-8"}])])
state = BetaFallbackState()

with state:
    message = client.beta.messages.create(
        model="claude-fable-5",
        max_tokens=1024,
        messages=[{"role": "user", "content": "Hello, Claude"}],
    )
print(f"served by: {message.model}")
```